`generate_tool_call_response()` in the Python tool runner, named `generateToolResponse()` in TypeScript, runs a turn's tool calls even when that turn stopped with `schema_enforcement_failed` (a schema mismatch, reported by models later than Claude 5.5). The tool runner is the beta Claude SDK helper for the tool loop. Call the method only when the stop reason is `tool_use`, and make the same check before running a call in your own code. In Python:

```python
for message in runner:
    if message.stop_reason != "tool_use":
        continue
    tool_response = runner.generate_tool_call_response()
```